**Python snippet to print the repos Claude can write to through a Claude Tag Bundle?**

Call `retrieve` with the Bundle's `capp_` ID and loop over `result.repositories`, which is the write access list:

```python
import anthropic

client = anthropic.Anthropic()

result = client.beta.organization.claude_tag.bundles.repositories.retrieve(
    "capp_011CZkZjLP1cWxj5EtMmdgbq"
)

for repository in result.repositories:
    print(repository)
```

That single request returns both of the Bundle's lists, so the read-only GitHub repositories are already available in `result.read_only_repositories`. Put an Enterprise Admin API key with the `read:claude_tag` scope in `ANTHROPIC_API_KEY` before running it. The Claude Tag API is in beta and available to Claude Enterprise organizations only.